# Comparing Claude model IDs on the Claude API and Google Cloud

Two questions settle how a Claude model ID is spelled on these platforms: which generation the model belongs to, and which Google Cloud offering serves it. There are two such offerings, Claude Models on Google Cloud (Anthropic managed) and Claude Models on Google Cloud (Google managed).

| Platform | 4.6 generation and later | Before the 4.6 generation |
|---|---|---|
| Claude API | `claude-opus-4-7` | `claude-haiku-4-5-20251001` |
| Google Cloud (Anthropic managed) | same format as the Claude API | same format as the Claude API |
| Google Cloud (Google managed) | same format as the Claude API | `claude-haiku-4-5@20251001` |

**Newer models.** Beginning with the Claude 4.6 generation, the Claude API format is `claude-{name}-{major}[-{minor}]`, with no date. IDs such as `claude-sonnet-4-6`, `claude-opus-4-6` and `claude-opus-4-8` include the minor segment. A major-version release leaves it out, so Claude Sonnet 5 is `claude-sonnet-5` and Claude Opus 5 is `claude-opus-5`. Both Google Cloud offerings match this format, whichever party manages them.

**Earlier models.** Before the 4.6 generation, the Claude API ID ends in a snapshot date, an eight-digit value in year, month, day order: `claude-{name}-{major}-{minor}-{YYYYMMDD}`. The Anthropic managed offering writes it the same way, with a hyphen ahead of the date.

**The one cell that differs.** The Google managed offering separates the date with `@`, giving `claude-{name}-{major}-{minor}@{YYYYMMDD}`. In the Claude Haiku 4.5 example the date `20251001` is identical in both spellings, and only the separator changes. Since IDs from the 4.6 generation onward have no date to separate, the `@` form applies only to the earlier models.